Every hackathon at a fintech startup left behind another experimental link between Claude and an internal tool. Now the payroll reporting team wants one, and claude.ai answers **Limit of 10 tunnels reached**.

Those links are MCP tunnels, and a Claude Enterprise organization has a limit of 10. The message **This organization already has the maximum number of tunnels it may create** has the same fix. An Owner either removes a tunnel that isn't used, working with the person who runs its tunnel stack, or asks the Anthropic account team about the limit.

The choice of tunnel deserves care, because removing a tunnel archives it and archiving is permanent. If someone later runs setup against that tunnel, setup fails with a 400 for an archived tunnel, and the remedy is to set up a new tunnel.